**An unexplained CA on a tunnel, and related warning signs**

Nobody on the team recognizes a certificate authority (CA) or token on a Claude Enterprise MCP tunnel, even after checking every install's CA fingerprint. That situation calls for the compromise response. So does a suspected break-in to an Owner's session or account, or a second failed attempt at revoking a leaked token. A suspected break-in to a host or cluster running the stack also qualifies, and there every tunnel installed on it gets its own response. The leaked-token procedure is for incidents that match none of the compromise cases.